The `settings` rows returned by the Compliance API's effective organization settings endpoint are not the same for every organization. A setting is left out when the organization's administrators cannot change it, either because Anthropic policy controls it or because it is not available to that organization. Read a missing row as "not controllable by this organization's administrators", and do not read it as "off".